Lab meetings in Rafael's group end with messy notes and a vague sense of who promised what. As the group's coordinator, he spends time after each meeting pulling out tasks and chasing owners.

A Claude skill, a set of written instructions Claude opens when a job matches it, suits this repeated chore. Claude Academy's AI Fluency for Scientists (beta) course describes an "action list" skill: from the meeting notes, list each action, its owner and its due date, and write "unassigned" rather than guess.

Rafael needs it after every meeting, and an AI is good at pulling items out of messy notes. The result is also checkable. Rafael was in the room, so he can tell when an action is missing, and any row marked "unassigned" shows him where he still has to find an owner.